**I have one hook script that runs both on my laptop and in Claude Code cloud sessions, and a few steps should only happen in the cloud. How can the script tell where it is?**

Read the `CLAUDE_CODE_REMOTE` environment variable. It is set to `true` automatically whenever Claude Code runs as a cloud session, so you don't need to define it yourself. Hooks and setup scripts can both check it to detect a cloud session and branch on the result:

```bash
if [ "$CLAUDE_CODE_REMOTE" = "true" ]; then
  echo "Running in a cloud session"
fi
```

Compare against the value `true`. Many other Claude Code variables are switched on with `1`, but this one reports `true`.